# The `modernize-status` Command in the Code Modernization Plugin

Anthropic's claude-plugins-official repository includes Code Modernization, a Claude Code plugin for understanding, planning, modernizing and proving legacy code. Its `modernize-status` command answers the question "Where am I?" It takes one argument, `<system>`, and tells Claude to report on a single screen how far that system's modernization has progressed, which artifacts are stale, and exactly which command to run next. Its own description names it as the place to start when unsure.

The command is an inspection and changes nothing, with one exception: it refreshes `analysis/$system/REPORT.html` by running

```
python3 "${CLAUDE_PLUGIN_ROOT}/scripts/build_report.py" $system
```

That refresh is only a convenience. When the script fails or `python3` is not available, Claude is to mention it in one line and continue.

The work proceeds in four steps. First comes an inventory of `analysis/$system/` and `modernized/$system*/`, laid out as a table with one row per stage that shows whether each artifact is present and when it was modified. A staleness check follows, then a secrets hygiene check, and last a verdict.

The verdict is three lines long. "Where you are" gives the furthest completed stage and how much it covers. "What is stale" lists out-of-date artifacts or says "nothing". "Next command" gives the single most useful next step as an exact command line to paste, with a one-line reason.

A system with no modernization work yet gets a fixed answer:

```
/code-modernization:modernize $system --source <path to the code>
```

That command asks what the person wants and starts preflight.